**Design note: the certificate timeline of an MCP tunnel**

For MCP tunnels on Claude Platform (research preview), the setup component divides certificate work between a subcommand that needs credentials for the Claude API and one that makes no API calls.

Provisioning is the API-facing half. `setup init` registers the certificate authority (CA) it generates and retrieves the tunnel token, and it authenticates with Workload Identity Federation (WIF). The federation rule named in `ANTHROPIC_FEDERATION_RULE_ID` also determines the service account, so the job's environment can leave out `ANTHROPIC_SERVICE_ACCOUNT_ID`.

Renewal is the other half. `setup renew-cert` uses the stored CA to sign a replacement server certificate without calling the API.

Two durations set the rhythm of renewal. `--cert-duration`, accepted by both subcommands, is the server certificate's lifetime and defaults to `2160h` (90 days). `--renew-before`, a flag of `setup renew-cert`, is a threshold: if the existing certificate has more than that much time left, renewal is skipped.

Consider a daily job with the default lifetime and `--renew-before=720h`, which equals 30 days.

| Certificate age | Validity left | Result of the run |
| --- | --- | --- |
| 10 days | 80 days | No-op |
| 45 days | 45 days | No-op |
| 61 days | 29 days | New 90-day certificate |

The job stays idle for roughly the first 60 days and then renews, so a fixed schedule is safe. Without the flag, the threshold falls back to `0` and every run in the table would issue a new certificate.